"Where do the house rules go?" asks a developer wiring Claude into a tabletop game shop's rules helper through Amazon Bedrock's Converse API. The helper needs standing instructions from the first turn, and later, when a tournament round starts, it needs a new instruction added partway through the same chat.

The standing instructions have a home in Converse: its top-level `system` parameter accepts system instructions for Claude. The second need points to a different API. On the `bedrock-runtime` endpoint, adding system instructions mid-conversation is done with the InvokeModel API, so the tournament feature means calling InvokeModel for those conversations. The model matters too. Mid-conversation system messages on `bedrock-runtime` are limited to select models and are not available on Claude Sonnet 5, so the developer should confirm the shop's model against the feature's availability list before switching.